`events/unsubscribe` is the eager cleanup method for webhook subscriptions in the MCP Events extension (SEP-3415, Final, created 2026-10-05). A call frees server resources and halts deliveries at once, with no wait for the subscription's TTL (time to live) to run out. Correctness does not depend on it, since a subscription expires once the client stops refreshing. The exception is a no-expiry subscription, which never lapses, so this method is the only cleanup a client can initiate for it. A server that grants no expiry MUST NOT count on ever receiving the call.